**Can someone show me a curl command to reveal a tunnel token?**

*I just want to grab the token from my terminal. Do I need to send a JSON body?*

No body is needed. Send an empty POST with `Content-Length: 0` to the Reveal Tunnel Token endpoint of the Claude API's Tunnels API. Set `TUNNEL_ID` to your tunnel's ID (`tnl_...`) and `ANTHROPIC_API_KEY` to your API key:

```bash
curl https://api.anthropic.com/v1/tunnels/$TUNNEL_ID/reveal_token \
    -X POST \
    -H 'Content-Length: 0' \
    -H 'anthropic-version: 2026-10-21' \
    -H 'anthropic-beta: mcp-tunnels-2026-06-22' \
    -H "Authorization: Bearer $ANTHROPIC_API_KEY"
```

The connector token that runs the tunnel comes back in the `tunnel_token` field; treat it as a credential. The `anthropic-beta` header is required because the Tunnels API is in research preview, and the API may change without a deprecation period.